**A gateway migration during dispatch hours**

Dispatchers at a recycling company use Claude Enterprise all day to look up truck routes. The cluster limits outbound traffic, a new company gateway is being introduced, and the developer wants to avoid dropping the connections that are open now.

This is an MCP tunnel that is already running with the Helm chart's egress policy, and such a stack allows a forward proxy in two stages. In the first change, the proxy's `cidr` and `port` are added under `networkPolicy.egress.mcpServers` in `values.yaml`, next to the existing MCP servers:

```yaml
networkPolicy:
  egress:
    mcpServers:
      - {cidr: 10.0.12.7/32, port: 9000}    # MCP server
      - {cidr: 10.20.0.15/32, port: 3128}   # forward proxy
```

The `anthropic` key keeps its current value, because a new one can cut the old pods' connections. It changes only in a second egress policy change. A new install, by contrast, gives `anthropic` the proxy's IP ranges and port from the start.